A warehouse inventory assistant has been calling Claude on Amazon Bedrock's `bedrock-runtime` endpoint with the model ID `global.anthropic.claude-opus-4-6-v1`. Its developer now wants requests to pass through one geography instead of whichever region has capacity, and he wonders how much of the integration needs rewriting.

Regional endpoints, also called CRIS, fit this goal because they guarantee data routing through a specific geographic region. To use one, he swaps the `global.` at the start of the model ID for a regional prefix. For Claude Opus 4.6 in the United States, the result is:

```text
us.anthropic.claude-opus-4-6-v1
```

Regional prefixes are named for their geography, for example `au` for Australia and `jp` for Japan. He cannot pick freely among them: the prefix has to be one that his particular model takes. The request must also go to an AWS region covered by that prefix, such as `us-west-2` for `us.`.